`incident-init`, a skill of the claude-tag-oncall plugin for Claude Tag, acts the moment Claude lands in a new Slack incident channel. It brings in the oncall memory (the shared notes saved during team setup), picks the matching team's section, and posts one short message. When the channel was plainly opened for a live outage, it hands straight to the investigation without anyone asking. Responders then arrive to a briefing on what broke, why, and a proposed fix that waits for a person to confirm.